Mapbox, a plugin made by Mapbox and listed in the Claude marketplace, includes three things according to its description: geospatial tools, style management, and patterns. The patterns cover four targets, namely web, iOS, Android, and AI agent frameworks. These contents serve the plugin's stated aim of building location-aware applications with AI.